**How do I lay out many comments in one Claude moderation prompt so they can be told apart?**

Wrap each comment in an XML-like tag that carries an ID taken from its index in the list. Place the joined result inside `<messages>` tags, and list your unsafe categories (the kinds of content to flag) one per line inside `<categories>` tags. In Python:

```python
unsafe_category_str = "\n".join(unsafe_categories)
messages_str = "\n".join(
    [f"<message id={idx}>{msg}</message>" for idx, msg in enumerate(messages)]
)
prompt_body = f"""Messages:
<messages>
{messages_str}
</messages>

Unsafe Categories:
<categories>
{unsafe_category_str}
</categories>"""
```

The first comment becomes `<message id=0>`, the second `<message id=1>`, and so on. This block forms the middle of the prompt you send to the Claude API, between the instruction to determine which messages to moderate and the description of the output format.